**Q: Before I decide on a connector request, I'd like to see who asked for it. Is there a Rust call for that?**

Yes. The Anthropic Rust SDK nests a `requesters()` accessor under connector requests, in the beta part of the client. Call `client.beta().organization().connector_requests().requesters().list(RequesterListParams)` to list the requesters of a connector request.

It sends `GET /v1/organizations/connector_requests/{directory_connector_id}/requesters`, so the request is identified by `directory_connector_id`, just as it is for `retrieve`, `approve` and `deny` on `connector_requests()`. Awaiting the call returns `Page<BetaConnectorRequestRequester>`. `list` is the only method on `requesters()`.

```rust
// params: RequesterListParams
client.beta().organization().connector_requests().requesters().list(params).await
```